A dependency install keeps failing for Tomás, who builds lab-results software. His Claude Code cloud session can't reach the package registry that his project uses. His company is on Claude Enterprise with the unified HIPAA configuration applied, and cloud sessions are on.

Under this configuration, an Owner of the Claude organization sets which domains cloud sessions can reach. Tomás asks an Owner to allow the registry's domain and gives its exact name.

His first idea, one wildcard entry to cover every subdomain, wouldn't work, because cloud sessions skip wildcard entries. Pointing at the company's internal mirror wouldn't help either: internal names, such as those ending in `.internal` or `.local`, are skipped too. The Owner should review the network policy first, since the Business Associate Agreement doesn't cover data that leaves through network access.